**Finding the status and the reasons on a pull request**

To learn the current reasons behind an approval result on a GitHub pull request, look for Claude's comment at the spot in the conversation where it was first posted. It is edited in place when the result changes, so it does not move. For the approval status itself, go to the bottom of the **Conversation** tab and read the text beside the check's name, which is called its title. The comment and the check are the two outputs of Claude Approvals.